# Setting up Claude for a law practice: four things to check

Anthropic suggests four points for lawyers and legal teams to consider when they use Claude for research, drafting, contract review or litigation prep. The suggestions reflect Anthropic's products and its perspective on publicly available legal authorities as of June 2026, and they are not legal advice.

1. **Confirm the contract.** Find out whether you are on Anthropic's commercial terms, which come with a DPA (the data-processing terms) and the no-training commitment. Under these terms, customer content from Team and Enterprise plans, the Claude Platform and the API is by default not used to train Anthropic's models. Anthropic calls commercial terms the baseline expectation for legal technology.

2. **Weigh the sensitivity of the matter.** Ask whether it calls for Zero Data Retention (ZDR) or an in-tenancy deployment. ZDR is an option for API customers on eligible endpoints and models. In-tenancy means using Claude via AWS Bedrock or Google Cloud Vertex AI. That route changes where your data resides and whom you contract with, but it does not by itself switch off safety monitoring.

3. **Plan the supervision.** Decide how a lawyer will stay in the loop, how Claude's output will be verified against primary sources, and how your AI use will be documented.

4. **Reread your client paperwork.** Look at your own client-consent and engagement-letter practices. Several bar opinions address them, ABA Formal Op. 512 (2024) among them.

The right answer on each point depends on your jurisdiction, your clients and your matters.